**From launch to a clean exit in a Zoom Electron app**

Taking an Electron app from startup into a Zoom meeting and out again involves seven steps. Three come before entry: the app initializes the SDK wrapper, authenticates with an SDK JWT, and configures meeting parameters and settings controllers. Fourth, it joins or starts the meeting. Binding meeting controllers and events is fifth, optional raw data and advanced modules are sixth, and the seventh is leaving the meeting while releasing SDK resources cleanly. This ordering is the one recommended by the "Lifecycle Workflow" page for the Electron Meeting SDK in Zoom's partner-built Claude plugin.